**`external_user_onboarded_at`, `order_by=name` and `external_user_details` on user profiles (Java SDK)**

User profiles in the Anthropic Java SDK gained these items across two releases. Version 2.60.0 (2026-09-01) added `external_user_onboarded_at` and allowed the user profile list to be sorted by name with `order_by=name`. Version 2.62.0 (2026-09-10) added `external_user_details` and the beta value `user-profiles-2026-09-04`. User Profiles became generally available later, in version 2.74.0 (2026-10-20).